An online plant nursery wants misspelled Latin names corrected throughout its catalog. The developer's instruction reads "edit `catalog.xml` in place," and the corrected catalog never replaces the file that was provided.

In Claude Managed Agents, a beta feature, mounted files are read-only copies, so editing in place is the wrong request. An agent that needs a modified version writes it to a new path inside the sandbox. The Python SDK resource entry stays as it was:

```python
resources = [
    {"type": "file", "file_id": "file_abc123", "mount_path": "/catalog.xml"},
]
```

Only the instruction changes: read `/mnt/session/uploads/catalog.xml`, fix the names, and write the result to `/mnt/session/outputs/catalog-corrected.xml`. Any new path in the sandbox can hold a working version, but the outputs directory is the useful choice for the final one, since files written there become available through the Files API, scoped to the session.